Porting a legacy application to a new language can mean 200,000 tokens of generated code. A code-migration service produced that much per request on Claude Opus 5.5 through the Message Batches API, using the beta header `output-300k-2026-03-24`. Its organization is now verified, and the developer plans to keep the header while switching to Claude Mythos 5.1.

The plan needs changing. That beta header allows up to 300k output tokens on the Message Batches API for these models: Claude Opus 5.5, Opus 5, Opus 4.8, Opus 4.7, Opus 4.6, Sonnet 5.5, Sonnet 5, Sonnet 4.6 and Haiku 5.5. Claude Mythos 5.1 is not on the list. Its max output is 128K tokens on the synchronous Messages API.

The developer can split each port into pieces under 128K tokens for Claude Mythos 5.1, or leave the longest jobs on a listed model.